**Q: Need quick feature tests for WebRTC and for Zoom's Stay Awake feature. What do I check?**

A: The browser-support reference in the Zoom plugin for Claude (anthropics/knowledge-work-plugins) shows one test for each, for use with the Zoom Meeting SDK for Web:

```javascript
// Check WebRTC support
const hasWebRTC = !!(window.RTCPeerConnection || 
                     window.webkitRTCPeerConnection || 
                     window.mozRTCPeerConnection);

// Check WakeLock support (Stay Awake)
const hasWakeLock = 'wakeLock' in navigator;
```

The WebRTC test is true if any of three names is present on `window`: `RTCPeerConnection`, `webkitRTCPeerConnection` or `mozRTCPeerConnection`. The second test looks for `wakeLock` on `navigator`, because the SDK's Stay Awake feature uses the WakeLock API. The reference lists Stay Awake under Component View, on Chrome 116+, Edge 90+ and Safari 16.4+.